**I'm designing the screen for our smart TV app. In Zoom's device flow, the user types a code on their phone instead of on the TV, yes? What should the TV show?**

Yes, the code is entered on a phone or computer. In the Device Authorization Flow as the partner-built Zoom plugin's OAuth guide lays it out, the TV displays two things: an instruction to go to zoom.us/activate, and the `user_code` that Zoom's OAuth server returned. The guide's sample wording is "Go to zoom.us/activate" and "Enter code: ABC-DEF", where ABC-DEF is an example code. The user opens that URL on the other device, enters the code and clicks "Allow".